**Worked example: when a scheduled deployment actually runs**

A developer creates a Claude Managed Agents scheduled deployment, a beta feature that starts agent sessions on a cron schedule. The Deployments API returns this object:

```json
{
  "id": "depl_01xyz",
  "status": "active",
  "paused_reason": null,
  "schedule": {
    "type": "cron",
    "expression": "0 20 * * 5",
    "timezone": "America/New_York",
    "last_run_at": null,
    "upcoming_runs_at": [
      "2026-05-09T00:00:00Z",
      "2026-05-16T00:00:00Z",
      "2026-05-23T00:00:00Z"
    ]
  }
}
```

The `type`, `expression` and `timezone` fields repeat the schedule that was sent (C# and Go spell the last two `Expression` and `Timezone`). The entries in `upcoming_runs_at` are seven days apart, which confirms the weekly cadence.

Those timestamps show the configured schedule exactly, but execution does not follow them to the second. The platform adds jitter to spread load: up to 15 percent of the interval between runs, bounded by a minimum of 5 seconds and a maximum of 9 minutes.

| Interval | 15 percent of it | Largest jitter |
|---|---|---|
| 1 week | 25.2 hours | 9 minutes (the maximum applies) |
| 1 hour | 9 minutes | 9 minutes |
| 10 minutes | 90 seconds | 90 seconds |
| 1 minute | 9 seconds | 9 seconds |

The one-minute row is the shortest case, since minute-level granularity is the finest that a `schedule` supports. For the weekly deployment above, a start that is a few minutes off the listed time is expected behavior.